**Named attributes in the `anthropic_beta_bedrock_agent` schema**

The Anthropic Terraform provider, which is in public beta, includes a data source named `anthropic_beta_bedrock_agent`. It retrieves a Managed Agents agent on Amazon Bedrock, identified by the required `agent_id` argument. At several points its schema describes the possibilities for a setting as a set of named, read-only nested attributes.

Effort is the first case. The `model.effort` attribute says how hard Claude works on each inference call, and it is a nested object instead of a plain string. Its five attributes are `low`, `medium`, `high`, `xhigh` and `max`. The provider's reference documentation lists no fields inside any of the five.

The permission policy for the `bash` tool has the same shape. Under `tools.agent_toolset_20260401.configs`, the `bash` tool's `permission_policy` holds three nested attributes: `always_allow`, `always_ask` and `auto`. These also have no documented inner fields.

Two list attributes use named attributes as well. The `skills` list, which describes the folders of skills available to the agent, has two of them: `s3_mount` and `sandbox_path`. The `tools` list, which holds the agent's tool configurations with every default filled in, has four:

- `agent_toolset_20260401`
- `custom`
- `mcp_toolset`
- `memory_toolset_20261030`

All of these attributes are read-only in the data source. They report how the agent is configured and are not arguments that a Terraform configuration supplies to it.